Most of what a greenhouse climate agent sends to Claude never changes: detailed definitions of tools for vents, misters and shade cloth. Its Java developer assumed that only a system prompt could be marked for reuse and considered copying the tool descriptions into one.

That copy is unnecessary. For prompt caching, the Claude Java SDK accepts cache control in more places than system text blocks. A tool definition takes it through `Tool.builder().cacheControl(...)`, and the request has a top-level `.cacheControl(...)` on `MessageCreateParams.Builder`. Both take a `CacheControlEphemeral`, the SDK's cache control type.

```java
CacheControlEphemeral cache = CacheControlEphemeral.builder().build();

// on a tool definition (other fields omitted)
Tool.builder().cacheControl(cache);

// at the top level of the request (other fields omitted)
MessageCreateParams.builder().cacheControl(cache);
```

To see whether caching is taking effect, the developer reads `cacheCreationInputTokens()` and `cacheReadInputTokens()` from `response.usage()`.